**Q: Why did Tidio build its support agent on Claude instead of ChatGPT?**

Tytus Gołas, CEO of the e-commerce customer service company Tidio, explained the choice in Anthropic's customer story. "ChatGPT wasn't a good solution for us," he said. "We needed something more sophisticated and developer-friendly that we could integrate into our system. Then we found Claude and fell in love." Gołas named what appealed to the company: "We loved the quality, design, and attention to building a solution for SaaS creators." These remarks are Tidio's own assessment from its evaluation of AI models. Claude went on to power Lyro, Tidio's AI agent.